**Independent resources in Claude Managed Agents**

Agents, environments, skills, vaults and memory stores are independent resources in Claude Managed Agents (beta). They don't belong to a single session, and deleting a session leaves all five kinds unaffected. Files uploaded through the Files API are unaffected as well. The exception is any file that the session itself produced: it is scoped to the session and is permanently deleted with the session's filesystem, so it has to be downloaded first if it matters.